Halfway through a database migration task, Ravi watches Claude Code issue a command and write part of an explanation before the stream breaks. The output stays on screen, followed by:

```text
API Error: Connection lost mid-response. The response above may be incomplete.
```

He expected an automatic resend. Claude Code avoids one here, because sending the request again could run the same tool calls, such as his command, twice. It keeps the output Claude completed and appends the notice instead of discarding the turn.

The notice appears when a streaming request fails mid-response after Claude has completed a block of text or a tool call, or has started one after finishing its thinking. The wording before `The response above may be incomplete.` names the cause. In an interactive session, Ravi picks up by replying `continue`.